# Decision guide: how should an eval runner call a Claude app?

An eval runner is the script that feeds each test input to a Claude-powered application and records the output for grading. Its route into the app determines what the eval measures.

**The option to rule out.** It is tempting to find the system prompt and model string in the codebase and build a fresh Claude API call from them. That call skips the app's retry logic, tool wiring, context assembly and everything else between an input arriving and Claude being called. The eval needs to exercise those parts.

**The three options to choose from.** Pick whichever is nearest to production while remaining safe to run N times in a row, where N is the number of cases.

| Option | What runs | When it fits |
|---|---|---|
| Real entry point | The app's own entry point, called directly | Repeated calls are safe |
| Prod API or endpoint with test or mock user IDs | The real code path, attributed to a test account | Activity needs to be isolated and easy to clean up |
| Thin test-mode wrapper | The entry point, with only prod-touching dependencies mocked | DB writes, outbound emails or external side effects must not fire |

With the wrapper, everything outside those dependencies stays real.

**Confirming the choice with a pilot.** Run the eval once, on the full set if that is cheap and on a handful of inputs if it is not. Then open the row that the runner wrote instead of trusting the number it printed. `model`, `usage`, the trace file and any guardrail fields chosen for the eval should be present and non-trivial. A field that is absent or zero here will be absent or zero across all N cases, and it usually cannot be rebuilt after the full run. Keep fixing the runner until one row is complete.